**Arcjet in the Claude marketplace**

Arcjet is one of the plugins listed in the Claude marketplace. Its listing calls Arcjet "the runtime security platform that ships in your AI code" and describes what it supplies as real-time security building blocks. A developer calls these building blocks from inside the application, and the call comes before an action happens.

The listing credits Arcjet with four jobs. It detects prompt injection, it authorizes the tool calls that agents make, it redacts sensitive data, and it blocks bots and abuse.

Three kinds of component make up the plugin. The first is a connector, named Arcjet, that connects to api.arcjet.com. The second is a set of skills, each aimed at adding or integrating Arcjet protection in code. The third is a component named security-analyst.

Among the skills, the one named simply `arcjet` spans several kinds of code. It adds Arcjet security protection in five places: HTTP routes, AI agent tool calls, MCP (Model Context Protocol) servers, background jobs and queue workers. The protections it covers include rate limiting, bot detection, email validation and prompt injection. Those five places mix code that answers web requests, such as an HTTP route, with code that does not, such as a queue worker or an agent's tool call, so a single skill applies to both.